# How to report Claude Tag spend by team

Claude Tag is Claude working in your Slack channels. Its channel work bills to the organization's usage balance rather than to any user's seat, and claude.ai reports that spend per channel, with no per-user view. A showback or chargeback report, which attributes costs to teams or departments, therefore starts from how the channels are arranged.

1. **Map channels to teams.** Structure channels so that each one corresponds to a single team or department.
2. **Give those channels their own scopes.**
3. **Open the usage page** at `claude.ai/admin-settings/usage/claude-tag`. This is where the organization's monthly spend limit is set, and it also holds the per-channel spend breakdown and the per-channel limits.
4. **Read the breakdown as the per-team report.** With each channel tied to one team, a channel's spend is that team's spend.
5. **Set per-channel spend limits.** Under this structure they act as team-level budgets.

Step 3 depends on your organization and role. Trial organizations that haven't enabled usage billing, single-seat Team plans and admins whose role can't view billing are redirected to personal usage settings, and an organization with a hybrid desktop deployment is redirected to personal settings. For an organization that bills through a reseller, the page isn't available.

If the report has to name individuals, the plan decides whether another route exists. Organizations on a Claude Enterprise plan can pull channel spend per Slack user from the Analytics API, which attributes Claude's channel work to individual Slack users. That attribution is for reporting: the work itself is still charged to the organization's usage balance.